**Letting Opus write the extraction instructions**

Every time his manager asks something new about the company's filings, a business intelligence developer rewrites the instructions for the model that reads them.

The Claude Cookbook recipe "Using Haiku as a sub-agent" assigns that writing to a model. Claude Opus 5.5 acts as the orchestrator, the model directing the work, and produces a specific prompt from the user's question. Claude Haiku 5.5 sub-agents, each reading one report, then receive it. With Anthropic's Python SDK and `client = Anthropic()`:

```python
def generate_haiku_prompt(question):
    messages = [
        {
            "role": "user",
            "content": [
                {
                    "type": "text",
                    "text": f"Based on the following question, please generate a specific prompt for an LLM sub-agent to extract relevant information from an earning's report PDF. Each sub-agent only has access to a single quarter's earnings report. Output only the prompt and nothing else.\n\nQuestion: {question}",
                }
            ],
        }
    ]
    response = client.messages.create(model="claude-opus-5-5", max_tokens=2048, messages=messages)
    return "".join(block.text for block in response.content if block.type == "text")
```

A different question needs only a different argument.